**Which desktop browser misses WebRTC video in Zoom web meetings?**

WebRTC video, tab audio sharing and Stay Awake (a feature built on the WakeLock API) are all missing in one desktop browser when an app uses the Zoom Meeting SDK for Web. That browser is Firefox. For video, the explanation is that a different implementation is used there instead of WebRTC video. The three gaps come from the known limitations listed in the browser-support reference of the partner-built Zoom plugin for Claude, in the `anthropics/knowledge-work-plugins` repository.